**How wording and formatting problems are written up in a deck check**

A wording problem on a slide is reported by Anthropic's ib-check-deck skill with its issue type, its slide, and a before-and-after pair:

```markdown
   - Current: "[quoted text]"
   - Suggested: "[replacement]"
```

A formatting problem also gets an issue type and a slide, followed by one line with a description and fix. The first kind of entry is called Language Polish and sits under Important Issues. The second is called Formatting and sits under Minor Issues. Both belong to the Deck Check Report template in the Pitch Agent plugin of anthropics/financial-services.